Upgrading a quilting-pattern designer to Claude Sonnet 5.6 raised a question in review. The app merges a user's earlier messages before resending a chat that includes the model's thinking blocks, and the developer hoped that any rule against such edits might skip their account.

It won't. On Claude Opus 5.6, Claude Sonnet 5.6, Claude Fable 5.2 and Claude Mythos 5.2, the history-editing enforcement associated with thinking block binding applies to every account.

The developer plans for it with thinking block-binding controls: `thinking.block_binding` and `input_transformations`, enabled by beta `thinking-binding-controls-2026-08-01`. They are in beta on the Claude API, Claude Platform on AWS, Amazon Bedrock and Vertex AI, and unconfirmed on Microsoft Foundry. Wherever that header is rejected, the app uses strip-and-retry. The beta provides the controls, while the enforcement on those four models holds regardless of the account.